The ChEMBL connector is an integration that gives Claude access to ChEMBL, a database run by EMBL-EBI. ChEMBL is a manually curated repository covering three kinds of information: bioactive molecules with drug-like properties, the biological targets of those molecules, and quantitative measurements of their activity. With the connector in place, Claude can draw on this compound data to speed up drug discovery work. The integration depends on Claude's ability to use remote connectors.